Mei has inherited a data-cleaning project from a colleague who left. She wants Claude to have standing guidance for the folder, but she barely knows the code and has no idea what to write first.

In a local session in the Code tab of Claude Desktop, Claude can propose a starting text. The **Environment** card in the session details panel, the cards beside the chat, may show **Instructions**, which opens the folder's `CLAUDE.md`. When **Instructions** is empty, Mei clicks **Draft for me**, and Claude suggests instructions based on the files in the folder. She can edit the instructions in the same place.

The draft option is for the case where **Instructions** is empty. Viewing and editing instructions there needs a Pro, Max, Ultra, Team, or Enterprise plan and Claude Desktop v18.19841.0 or later.